On Google Cloud, the two Claude offerings differ for tracing. Claude Models on Google Cloud (Anthropic managed) supports OpenTelemetry API tracing, as do Claude Platform on AWS and the Claude API, and the same three support API tracing combined with SDK tracing. Claude Models on Google Cloud (Google managed) has the overall OpenTelemetry feature listed as stable but is absent from the API tracing platforms. Microsoft Foundry, Amazon Bedrock, and Amazon Bedrock (bedrock-runtime) are in that same position.